**My eval prompt says "look at the code in this folder," and I launch `claude plugin eval .` from my plugin repo, so Claude should see those files. Why does it find nothing?**

The run doesn't start in your repo. Each run of a Claude Code plugin eval case begins in an empty working directory, so "this folder" has no files in it.

You have two options. Put whatever the task needs directly in the body of the case's `prompt.md`, or set up the workspace first. A self-contained prompt describes the material inline, for example: "Write me a commit message for this change: I renamed getUser to fetchUser and updated the three call sites."

Plugin evals run on Claude Code v2.1.269 or later.